**Finding out why a user's mod didn't load in Claude Code**

A user installs a mod (a code-running plugin) and nothing from it runs. If a company policy mod such as `acme-guard` excluded it, the evidence is in the debug log, and in the transcript too when the session hot-reloads a plugin directory. The text to search for varies by version. Claude Code releases older than v2.1.326 print `refused by acme-guard:` plus the reason given by the policy. From v2.1.326 on, look for a line containing `hooks module left out by acme-guard`.